**How to prepare an Inference hooks server for a large rollout**

Inference hooks, a Claude Enterprise feature, hold each governed request while your AI security server returns an allow or deny verdict. Work through these steps before enabling them widely.

1. **List what will wait.** Under enforcement, your server's round trip is added to every governed request in the organization. Turning on **Validate tool calls** makes any response that yields a tool call frame pause for a verdict, and turning on file checks makes each checked upload pause. Both of those waits also occur in shadow mode.

2. **Load-test against the timeout.** Ask your administrator which verdict timeout is set. It can be 1 to 10,000ms and is 5,000ms unless changed, and it governs prompt and tool call frames. Measure from connection through TLS handshake, request, and response, because all four consume the budget. Keep verdicts fast.

3. **Open the firewall to the right blocks.** Calls come from two blocks in Anthropic's published outbound IP ranges:

   ```
   160.79.104.0/21
   153.61.216.0/21
   ```

   The inbound ranges published alongside them do not cover all of these addresses, so do not allowlist those instead.

4. **Keep signature verification on.** Anthropic egress traffic other than Inference hooks uses the same blocks. The allowlist reduces exposure but cannot replace checking the `webhook-signature` header.

5. **Expect a single retry.** A failed connection attempt is repeated once, 100ms later, inside the same timeout budget. The repeat has an identical `webhook-id` and signature, so the ID works as an idempotency key. After your server responds, Anthropic never resends that exchange.